**Q: One Claude apps gateway, with a Bedrock upstream in GovCloud and another outside it. GovCloud users' conversations stay in GovCloud automatically, don't they?**

No. When the gateway has upstreams both inside and outside AWS GovCloud (US), a developer's whole conversation can go to an outside upstream without notice.

To prevent this, do two things in `gateway.yaml`. First, give every upstream a `groups` list, including the ones outside GovCloud. Second, keep each developer's groups on upstreams that are all inside GovCloud or all outside it. A developer whose groups span both sides breaks that second rule. This arrangement requires Claude Code v2.1.314 or later on the gateway server, so confirm the version before relying on it.